**Q: Our security review of unified Claude is done, so I can switch everyone over now, right?**

One stage sits in between. In Claude Academy's four-stage path for moving an Enterprise organization to unified Claude (chat and Cowork brought together in one experience), the security review is stage two and the rollout to everyone is stage four. Stage three is "Set up and pilot."

During that stage, you first agree your organization's settings and its spend, and then you start small. The full launch, "Roll out to everyone," comes after the pilot, and it's the point at which you tell people what changes and give them a first task.